**Uniform application of moderation guidelines by Claude**

Claude's advanced reasoning capabilities allow it to interpret complex moderation guidelines and apply them uniformly to user-generated content. That consistency helps ensure that all content is treated fairly. It also reduces the risk of inconsistent or biased moderation decisions, which can undermine user trust. A need for consistent policy decisions is one of the key indicators for using a large language model such as Claude instead of a traditional machine learning or rules-based approach.